Switching from a plan's included usage to usage credits doesn't pause auto-review in Claude Science; Claude goes on checking its analyses automatically, and the reviews draw on the credits. A notice above the message box appears in that situation. A user who wants to disable the checks across every chat, and to halt an automatic review underway in the open chat, selects **Turn off auto-review** in the notice.